**I generated an ECDSA P-384 key for MCP Registry DNS authentication. I assumed I could reuse a colleague's Ed25519 login command unchanged. Right?**

Not quite, because two things change. The private key is extracted with `openssl ec` and `grep -A4` rather than `openssl pkey` and `grep -A3`, and the login command gains `--algorithm ecdsap384`, a flag that the Ed25519 command does not include:

```bash
MY_DOMAIN="example.com"

PRIVATE_KEY="$(openssl ec -in key.pem -noout -text | grep -A4 "priv:" | tail -n +2 | tr -d ' :\n')"
mcp-publisher login dns --algorithm ecdsap384 --domain "${MY_DOMAIN}" --private-key "${PRIVATE_KEY}"
```

Here `key.pem` is your local P-384 key file. Run the command after your TXT record (the one with `k=ecdsap384`) has propagated at the domain apex. The ECDSA P-384 path works with macOS's built-in LibreSSL. The official MCP Registry is currently in preview.